**Briefing: Chaser in the Claude marketplace**

Chaser is a project management and task app built to run natively in Slack, and it appears as a plugin in the Claude marketplace under the short description "Task management and project tracking inside Slack." Its intended audience is teams whose work already happens in Slack.

Chaser's listing describes a single way of working. Team members create tasks, assign them and track them within their Slack conversations, so they don't have to move over to a separate tool. The listing also claims that adopting Chaser involves "no new app to learn and no training required." That statement is the listing's own description of the product.

For Claude, the plugin exposes 11 tools, and every one of their names begins with the prefix `tasks_`:

- `tasks_acknowledge`
- `tasks_complete`
- `tasks_complete_for`
- `tasks_complete_for_all`
- `tasks_create`
- `tasks_delete`
- `tasks_info`
- `tasks_list`
- `tasks_log_time`
- `tasks_reopen`
- `tasks_update`

Three of the eleven names share the stem `tasks_complete`, namely `tasks_complete` itself, `tasks_complete_for` and `tasks_complete_for_all`. The other eight each carry a distinct word or phrase after the prefix: acknowledge, create, delete, info, list, log_time, reopen and update. The listing presents the tools by name only, without parameters or descriptions.